An engineer maintains a spend-dashboard product that pulls Claude usage figures for its customers on a schedule. Nothing in her requests says which application sends them. For integrations built on the Usage and Cost API, the legacy reporting API for Claude Console organizations, Anthropic asks developers to set a `User-Agent` header, because it helps Anthropic understand usage patterns. The suggested form has an application name, a version and a URL: `User-Agent: YourApp/1.0.0 (https://yourapp.com)`. She adds it beside the version and Admin API key headers, substituting her own product's details:

```bash
curl "https://api.anthropic.com/v1/organizations/usage_report/messages?\
starting_at=2025-01-08T00:00:00Z&\
ending_at=2025-01-15T00:00:00Z&\
bucket_width=1d" \
  -H "anthropic-version: 2026-10-21" \
  -H "x-api-key: $ANTHROPIC_ADMIN_KEY" \
  -H "User-Agent: YourApp/1.0.0 (https://yourapp.com)"
```